If a Claude login link or verification code fails even though the email was received, the first step is to note the error message. A message about a phone number, seen while creating an account or logging in for the first time, points to phone number verification. For any other error, the user should look for disruptions or maintenance, and hold off on further troubleshooting until service returns if a system-wide incident is under way. That information is on the Claude status page.